**I include the beta header when I write project tags but skip it on reads. The reads all come back `404`. Related?**

Very likely. Project tags are a beta feature of the Claude Admin API, and the beta header, `ce-project-tags-2026-10-09`, has to go with every request, reads included. A missing header is one of the causes that make the endpoints unavailable to a request, and the symptom is a `404` error.

Add the header to the reads and list your tag keys as a check. If requests still return `404` with the header in place, there are two other causes to rule out: your organization might not have access to project tags, or the Admin API key might be for a parent organization instead of the one that holds the projects.